**How do I hook the listeners manager up to my sync service so notifications actually go somewhere?**

In the email-agent demo (anthropics/claude-agent-sdk-demos, TypeScript), listeners are event-driven scripts run by a `ListenersManager`. The demo's design has the `EmailSyncService` constructor create an `EmailAPI` instance and hand it to the manager, together with a callback that receives each notification. `ListenersManager` is imported from `../ccsdk/listeners-manager`.

```typescript
import { ListenersManager } from "../ccsdk/listeners-manager";
import { EmailAPI } from "./email-api";

// inside the EmailSyncService constructor
this.emailApi = new EmailAPI();
this.listenersManager = new ListenersManager(
  this.emailApi,
  (notification) => this.broadcastNotification(notification)
);
```

The first argument lets listeners act on mail, for example to star or archive it. The second routes their notifications into the service's own `broadcastNotification` method, which forwards them to WebSocket clients.